"Can riders see the fare rule behind each answer, no matter where we host it?" The question comes from the sales team of a company that sells a white-label transit helpdesk. Each city picks its own cloud provider, and the developer must say which deployments can support the promise.

Showing the rule calls for citations, which return the exact document passages that support Claude's claims. They are available through the Messages API, for all models, on seven platforms:

- Claude API
- Amazon Bedrock
- Amazon Bedrock (bedrock-runtime)
- Claude Platform on AWS
- Claude Models on Google Cloud (Anthropic managed)
- Claude Models on Google Cloud (Google managed)
- Microsoft Foundry

The developer sends the fare rules as a `document` content block whose `citations` field has `enabled` set to true, then displays each `cited_text`. One exception belongs in the reply to sales: citations are not available in Managed Agents.